**A small gem bump changed Sorbet signatures. Is that a bug?**

*So here's a funny one. I updated the `anthropic` gem without crossing a major version, looked at the diff, and some `.rbi` files were different. I was under the impression SemVer forbids that. Should I file an issue?*

No, an improved type definition is allowed in that kind of release. The Anthropic Ruby SDK follows SemVer (semantic versioning) conventions, and it classifies improvements to its `*.rbi` and `*.rbs` type definitions as non-breaking changes. Those files describe types and are non-runtime files. Because improving them doesn't count as a breaking change, the improvements don't have to wait for a new major version of the gem.